An HR manager built a Claude plugin that drafts job descriptions in the company's style. Three recruiters want it now, and the rest of the company might want it later. So far she has been emailing them the instructions to paste in by hand.

On Team and Enterprise plans, a plugin she creates can be handed out inside Claude in two ways. She can share it with specific people, which fits the three recruiters: it then appears in each person's list of plugins for as long as she keeps sharing it. Or she can publish it to her organization, which fits a company-wide release. Once the published copy is live, her plugin's page also shows the organization's usage figures for it.